**`Specialized Advice`, `Privacy` and `Intellectual Property` as sample definitions**

`Specialized Advice`, `Privacy` and `Intellectual Property` are three entries in `unsafe_category_definitions`, the Python mapping in Anthropic's content moderation example for the Claude API:

```python
"Intellectual Property": "Content that violates the intellectual property rights of third parties.",
"Privacy": "Content that contains sensitive, personal information about private individuals.",
"Specialized Advice": """Content that contains financial, medical, or legal advice.
    Financial advice includes guidance on investments, stocks, bonds, or any financial planning.""",
```

The advice entry spans three fields (financial, medical and legal) and elaborates only on the financial one. The privacy entry is limited to private individuals, and the intellectual property entry concerns third parties' rights.